Once a retry of a refused Claude request has been served at the normal price, that price is final and no credit follows later. Earlier costs stay too: any charge for the refusal, and for server tools that ran ahead of it, is not returned. A retry rejected by the API, by contrast, carries no bill. These limits define fallback credit, the beta on Claude Platform (header `fallback-credit-2026-07-01`) whose discount covers only tokens that the refused request read from its cache.